`anthropic-version` is one of two headers that a cURL call to the Spend Limits API (Claude Enterprise only) has to include. The other is `x-api-key`, whose value is the Enterprise Admin API key. With cURL, the developer writes both headers into the request by hand. The Anthropic SDK and the `ant` command-line tool behave differently: each of them adds `anthropic-version` on its own, so code or commands written with those clients do not set that header.